`notifications/message` is the method that carries an MCP server's log messages. In the `build-mcp-server` skill's server-capabilities reference, a TypeScript tool handler sends it through `extra.sendNotification`, with `level`, `logger` and `data` as params:

```typescript
await extra.sendNotification({
  method: "notifications/message",
  params: { level: "info", logger: "my-tool", data: { msg: "Processing", count: 42 } },
});
```

Python servers call `await ctx.info(...)` instead, and `ctx.debug`, `ctx.warning` and `ctx.error` are also available.